The memory tool on the Claude API lets Claude save files that persist across conversations, and your prompt can guide what goes into them. One example instruction narrows the saved material to a single subject:

```text
Only write down information relevant to <topic> in your memory system.
```

Replace `<topic>` with the subject your application cares about, and include the sentence in the prompt of a request that has the memory tool enabled.